Every quarter, Dmitri retires leftover hackathon workspaces in his university lab's Claude organization. His script currently logs "done" as soon as the request leaves, and he wants it to record which workspace was closed and when.

The response from Archive Workspace gives him both. This endpoint of the Claude API's beta organization API, `POST /v1/organizations/workspaces/{workspace_id}/archive`, returns HTTP 200 on success with a `BetaWorkspace` object. In that object, `type` is `"workspace"`, `id` holds the workspace ID, and `archived_at` holds a timestamp. An excerpt of an example response:

```json
{
  "id": "wrkspc_01AbCdEfGhJkLmNpQrStUvWx",
  "archived_at": "2024-11-01T23:59:27.427722Z",
  "type": "workspace"
}
```

Dmitri changes the script to check for status 200 first, then write `id` and `archived_at` from the body into his log.